# Recipe: two small helpers for a programmatic tool calling loop

**Goal.** Drive one turn of programmatic tool calling on the Claude API, where code written by Claude calls your tools from a code execution container (tool version `code_execution_20260120` or later). The Python helpers below work on the response JSON as a dict.

**Find calls that are waiting.** A pause has two marks: `stop_reason` equals `"tool_use"`, and a `tool_use` block has a `caller` naming a code execution version. Test for both. Responses tag that caller as `code_execution_20260120` whichever supported version the request declared.

```python
def pending_calls(response):
    if response["stop_reason"] != "tool_use":
        return []
    return [
        block for block in response["content"]
        if block["type"] == "tool_use"
        and block["caller"]["type"] == "code_execution_20260120"
    ]
```

**Answer all of them at once.** Here `run_tool` is your own function, which returns a string.

```python
def result_message(calls, run_tool):
    return {
        "role": "user",
        "content": [
            {
                "type": "tool_result",
                "tool_use_id": call["id"],
                "content": run_tool(call["name"], call["input"]),
            }
            for call in calls
        ],
    }
```

The message has exactly one `tool_result` per pending call. Do not split the results across messages or add text, since no other block type is allowed there.

**Repeat.** Send the message with the conversation history, the container ID and the original `tools`. The script resumes where it stopped, then either pauses with new programmatic calls or finishes and lets Claude carry on with the turn. Run `pending_calls` on every response.

**Stop.** The workflow is over when `stop_reason` is `"end_turn"`. That response contains a `code_execution_tool_result` block describing the run and, after it, the `text` block to show the user.

**Caution.** A `tool_use` block with `"caller": {"type": "direct"}` can still arrive and needs its own handling.